The Runway (runway.team) connector for Claude offers AI agents tools named for organizations, apps and groups. At the organization level it has `get_org` and `get_org_metrics`, for apps it has `get_app`, and for groups it has `create_user_group` and `delete_group`. The connector itself is meant for automating, coordinating and monitoring a team's mobile app releases.